**Spotting a paginated MCP prompt list**

The prompts in one `prompts/list` reply from a Model Context Protocol (MCP) server may not be all the prompts the server has. In specification 2026-07-28, a server signals that further results may be available by adding an opaque string token that marks the pagination position just after the last result it returned. That token is `nextCursor`, an optional field of `ListPromptsResult`.

```json
{
  "resultType": "complete",
  "prompts": [{ "name": "code_review" }],
  "nextCursor": "next-page-cursor",
  "ttlMs": 600000,
  "cacheScope": "public"
}
```